**`send_to_parent` in Claude Managed Agents**

`send_to_parent` is how a subagent in a Claude Managed Agents (beta) coordinator session reports its result to the coordinator, the agent that delegated the task. Every subagent works in a context of its own and has only its own tools, so reports from different roles can look quite unlike one another. A subagent's system prompt can specify the shape of the report, as this line from a case-study picker's prompt does.

```text
Return via send_to_parent: {"picks": [{"file": ..., "customer": ..., "why_relevant": ...}, ...]}
```